**Do I get a sandbox from Anthropic when I enable the bash tool?**

*I'm about to add `bash_20250124` to my Claude API requests. I figured the commands would run in some container on Anthropic's side, so my own server is safe. Is that how it works?*

No. Anthropic hosts no sandbox for client-side tools, the tools whose actions your own code executes, and both bash and the text editor are in that group. Claude returns a `tool_use` block, and the command runs wherever your handler runs it.

Any sandbox is yours to host. For the bash tool, that could be a container or a virtual machine. Set one up or use a restricted user, because the commands are untrusted model output and belong in an isolated environment.